Robotic-sounding output and difficulty with complex theological ideas were the two problems one company ran into when generating faith-based content with its first large language model. That model, a different LLM from Claude, fell short of fully meeting what this kind of content requires. The experience belongs to Pulpit AI, the sermon-to-content tool, in the period before it adopted Claude, according to Anthropic's customer case study.